A summer internship program has ended, and Carlos wants to remove the access level he built for the interns in Claude for government. He tries, and the removal is refused.

The access level is a self-managed seat tier, a bundle of allowed Claude models and spend limits that his organization created. An organization owner removes one by going to **People > Tiers**, opening the tier, and clicking **Delete**. The delete is refused if any users are still assigned to the tier, or if any group mapping on the **Group mappings** page points at it. Carlos needs to check both places, reassign or remove those references, and then delete the tier. Deletion is permanent, so he should be sure the tier isn't needed for next summer's interns. Anthropic-managed tiers can't be deleted at all.